Anything a person wants hidden from Claude should stay out of the web pages Claude is working in, because sensitive-data detection is incomplete and missed entries might reach Claude's context. Four kinds of typed input are meant to be hidden: password-field passwords, credit card details, one-time codes, and other data flagged as sensitive, Social Security numbers among them. A sign-in code that Claude retrieves from a connected app is different, since Claude sees it. These rules describe the built-in browser in Claude Desktop.